Stadium announcers read weather notes aloud between innings, and the C# tool that drafts those notes with Claude produces paragraphs that run too long. The developer wants to slip in a brevity reminder right after the weather data comes back.

With the beta tool runner in the Claude C# SDK, that means taking over message history for the turn. `runner.PushMessages(...)` flags state as modified, so the runner appends nothing itself, and the call supplies three messages in order: the assistant turn, the tool result, and the follow-up. It belongs on turns whose stop reason is `tool_use`. Below, `message` is the yielded response and `toolResult` is a `BetaToolResultBlockParam` built after running the tool.

```csharp
runner.PushMessages(
    new BetaAssistantMessageParam
    {
        Content = new BetaMessageContentParam(
            JsonSerializer.SerializeToElement(
                message.Content.Select(block => block.Json).ToArray()
            )
        ),
    },
    new BetaUserMessageParam { Content = new List<BetaContentBlockParam> { toolResult } },
    new BetaUserMessageParam { Content = "Please be concise in your response." }
);
```